When a streaming client watches Claude call web search directly, it needs no separate channel, since everything comes through the Claude API's ordinary server-sent events. The result is fully readable at its `content_block_start` event, and no deltas follow. The call is different: it opens with `content_block_start` and its input builds up over `input_json_delta` events, exactly as for a client `tool_use` block. Event names can be tool-specific for some server tools. The block that holds the call is `server_tool_use`.